Clay, a prospecting and account research plugin in the Claude marketplace, has seven tools named in its listing:

- `find-and-enrich-contacts-at-company`
- `find-and-enrich-list-of-contacts`
- `find-and-enrich-company`
- `add-contact-data-points`
- `add-company-data-points`
- `get-credits-available`
- `get-existing-search`

Three of the names begin with `find-and-enrich`, two begin with `add`, and two begin with `get`. The listing shows them under a heading titled Tools.